**I'm writing a cleanup script that retires old agents and logs the time of each retirement. Should I generate that timestamp locally?**

You don't need to, because the response includes it. With the Python SDK for Claude Managed Agents (beta), call `client.beta.agents.archive` with the agent's ID and read `archived_at`, which holds the archive timestamp:

```python
archived = client.beta.agents.archive(agent.id)

print(f"Archived at: {archived.archived_at.isoformat()}")
```

The field is named `archivedAt` in Java and PHP, and `ArchivedAt` in C# and Go.

Have the script select its targets carefully, since archiving is irreversible. An archived agent is read-only and new sessions cannot reference it, although sessions that already exist continue to run.